**How does Ask Aya handle workers' conversation data? Wouldn't NDWA want to keep all of it to learn from?**

The National Domestic Workers Alliance (NDWA) chose not to. Its privacy design for Ask Aya, the Claude-based tool for domestic workers, included a zero-data retention agreement with Anthropic. NDWA also built its own systems to anonymize and aggregate conversations, which lets it track themes while respecting users' privacy. For president and co-founder Ai-jen Poo, giving up the data was an obvious tradeoff. She called worker organizations "one of the last institutions that working people actually do trust," and continued, "and so it's worth not having that data, because it's worth more than anything."